A model alias doesn't take a Claude API request with a structured outputs schema across the line between Claude 5.5 and later models. If the request runs on Claude Mythos Preview or on a model whose version is 5.5 or lower, the alias won't move it to a later model. The server-side fallback setting `fallbacks: "default"` has the same limit. Crossing over requires the later model to be named in `model` or in a `fallbacks` entry.